**Q: What's inside a channel record from the Claude Tag API, and where do Slack's own IDs appear in the JSON?**

A channel object carries the channel's IDs, its settings together with their sources, and when it was set up and last changed. Slack's identifiers are nested under `slack`, as `workspace_id` and `channel_id`. The object's `type` is `slack_channel`.

A workspace object uses the same fields, with two differences in content: `type` is `slack_workspace`, and `slack` contains `workspace_id` alone. Code that reads `channel_id` from `slack` therefore works only on channel objects, and `type` tells you which kind you have. The Claude Tag API is in beta and open to Claude Enterprise organizations only.